Two people on a data team want different things from the automatic compaction that Claude Code performs on long conversations left unattended. Ravi's sessions rarely reach 200K tokens, so he would like a different threshold. Mei wants her long sessions left exactly as they are while she is away.

The feature is idle compaction: in the terminal, a 200K+ token conversation idle for about 54 minutes is compacted before its one-hour prompt cache expires. The Claude Code 2.1.299 changelog lists a control for each of them. Ravi can set the `CLAUDE_CODE_IDLE_COMPACT_MIN_TOKENS` variable, which changes the 200K-token minimum. Mei can turn idle compaction off in settings.json:

```json
{
  "idleCompaction": false
}
```

Both controls need v2.1.290 or later, so anyone on an older install has to update before relying on either one.